Volunteers at a local history archive consult an assistant about one very large town chronicle. They read for a while, ask something, then go back to their boxes for thirty or forty minutes. The developer wants the chronicle's instructions kept ready across those pauses.

A system prompt cached for one hour fits this rhythm, since the Claude API's default cache lifetime is 5 minutes. In the TypeScript SDK, `system` is passed as an array with one text block, and that block carries `cache_control` with `ttl: "1h"`:

```typescript
const response = await client.messages.create({
  model: "claude-opus-5-6",
  max_tokens: 16000,
  system: [
    {
      type: "text",
      text: "You are an expert on this large document...",
      cache_control: { type: "ephemeral", ttl: "1h" },
    },
  ],
  messages: [{ role: "user", content: "Summarize the key points" }],
});
```

The `text` value must be the same on every call. Prompt caching matches on the request's prefix, and any byte change there invalidates whatever comes after it.